**A major upgrade of `anthropic-ai/sdk`**

Upgrading `anthropic-ai/sdk` to a new major version is how a PHP application switches to a newer Claude API version. The Anthropic PHP SDK ties the API version of its requests to its major version, so the API version changes when that number changes. For `2026-10-21`, the first release that qualifies is 1.0.0:

```bash
composer require "anthropic-ai/sdk:^1.0"
```

The guide "Migrating to API version 2026-10-21" explains how to carry out that upgrade.